An AI agent that needs to find content held in an Egnyte domain, pull it out and analyze it can do so through an MCP server built for that purpose. The Claude marketplace lists it as the Egnyte MCP server, and the listing states that it supports these three tasks securely for content in any Egnyte domain.